"Approaching session limit" and "Approaching weekly limit" are the usage warnings that Claude shows when a user is nearing one of their plan's limits. The first refers to the five-hour session limit, which verified Ultra accounts don't have, and the second refers to a weekly limit. When the percentage is available, Claude replaces that wording with the amount consumed so far, for example "You've used X% of your weekly limit."